**A new runner that can't connect**

Tomas added a runner for his analytics team's Claude Code sessions, and every session it picks up fails. The message contains `reach the self-hosted agent proxy at`, followed by a host, a port, and a reason that describes a connection failure.

That message comes from the test a runner performs before each session, when it tries for 5 seconds to connect to the self-hosted Agent Proxy and complete a TLS handshake. When the stated reason is a connection failure, Tomas has three things to confirm:

1. The Agent Proxy is running.
2. This runner resolves the proxy's host name.
3. This runner reaches the proxy's port.

The last two checks concern the failing runner itself, so a successful lookup from another machine doesn't settle them.